# Onboarding Memo: Working with the Plugins API from Any SDK Language

Welcome to the team that automates plugin management for our Claude Enterprise organization. This memo explains what we use the Plugins API for, where credentials come from and how to find the endpoints in your language.

**What the API does for us.** It lets our pipelines publish plugins and new versions, and it lets us select the version that members are served. We also use it to decide who can use each plugin, to keep an inventory, to download plugin files for review, and to check a Git marketplace ahead of connecting it.

**Where the key comes from.** Calls require an Enterprise Admin API key, which our primary owner creates. The place for this is the API settings page in claude.ai, `https://claude.ai/admin-settings/api-access`, shown as **API** under **Organization settings**. Our scripts read the key from the `ANTHROPIC_API_KEY` environment variable.

**Where the endpoints live.** The SDK groups them under the organization namespace, whose spelling varies by language:

| Tool | Entry point |
| --- | --- |
| Python SDK (the default spelling) | `client.organization` |
| C# and Go SDKs | `client.Organization` |
| Java and Rust SDKs | `client.organization()` |
| PHP SDK | `$client->organization` |
| `ant` CLI | `ant organization` |

Both the SDK and the `ant` CLI send the `anthropic-version` header on your behalf.

**A first call.** This Python example lists the plugins in the organization's own marketplaces, newest first:

```python
import anthropic

client = anthropic.Anthropic()

plugins = client.organization.plugins.list(owner_type="organization", limit=20)

for plugin in plugins:
    print(f"{plugin.id}: {plugin.name}")
```